"I'll now run the export script," the assistant writes, and then nothing runs. A bookkeeper building an invoice reconciliation tool has been pairing with Claude Fable 5 since morning and wonders whether the session is broken.

It isn't. Deep into long sessions, Claude Fable 5 shows rare cases of early stopping: it ends a turn with a text-only statement of intent and no tool call, or asks permission though it already has enough to proceed. Replying "continue" or "go ahead and do it end to end" is sufficient.

To define when a pause is appropriate, add a checkpoint instruction:

```text
Pause for the user only when the work genuinely requires them: a destructive or irreversible action, a real scope change, or input that only they can provide. If you hit one of these, ask and end the turn, rather than ending on a promise.
```